Every engineer who picks up Amara's Claude Code plugin needs a personal token for the deployment API. So far she has asked them in chat to edit a file by hand and paste it in, and people keep skipping the step.

Claude Code can ask for the value instead. In the plugin manifest, `.claude-plugin/plugin.json`, the `userConfig` key declares the values that Claude Code prompts the user for:

```json
{
  "name": "deploy-tools",
  "userConfig": {
    "api_token": {
      "type": "string",
      "title": "API token",
      "description": "Token for the deployment API",
      "sensitive": true
    }
  }
}
```

The option is keyed `api_token` and sets a type, a title, a description and `"sensitive": true`. Amara should spell those keys carefully. A `userConfig` option is a strict object, so an unknown key inside it is an error and the plugin doesn't load.